**Q: Which tools does the FullEnrich plugin give Claude for searching, and are there any for listing things like industries?**

FullEnrich's Claude marketplace listing shows three search tools and three list tools among its 13 tools.

The search tools are:
- `search_people`
- `search_companies`
- `search_contact_by_email`

The list tools are:
- `list_industries`
- `list_seniorities`
- `list_functions_subfunctions`

These six belong to a plugin for finding B2B contacts and companies in Claude, and using it requires a FullEnrich account. FullEnrich says search previews are free, but reverse email lookup and search exports consume credits, as does enrichment of contacts with work emails and phone numbers.